Writing a prompt, trying it on sample inputs and judging the results could all be done in one tool after Anthropic's July 9, 2024 release. Among the additions were test cases that Claude creates automatically and a view that places the outputs of several prompts side by side. The tool in question is the Anthropic Console, Anthropic's developer console, where users could now generate, test and evaluate prompts directly.